For months, every build that a textile mill's pipeline uploaded reached staff without an extra step. Then a loom technician published an improved version into the company's maintenance helper for Claude, and later pipeline builds stopped arriving.

The publish changed the plugin's state. In Claude Enterprise, with content scanning on, a version that a member or an administrator publishes into an unpinned organization-owned plugin is both served to members and pinned once the publish goes through. `GET /v1/organizations/plugins/{plugin_id}` now shows `served_version_pinned` as `true`.

On a pinned plugin, a new version uploaded through the Plugins API is stored and advances `latest_version_id`, but it is not served until someone chooses it. A pin cannot be removed, so the pipeline needs a further step: choose the desired version with `POST /v1/organizations/plugins/{plugin_id}`, using an Enterprise Admin API key with `write:plugins`.